**What do MCP servers actually add to an agent in self-hosted Claude Managed Agents? I'm new to this.**

Model Context Protocol (MCP) servers give an agent tools for working in other systems. An issue tracker is a typical example: once connected through an MCP server, the agent has tools for working in it.

In self-hosted Claude Managed Agents, two situations call for one. The first is when you want agents to read or update data in a service that your team uses. The second is when you have internal tools that can be reached only from your own network. Your self-hosted server makes the connection from inside that network, and it contacts only MCP hosts that you have put on its allowlist.